Project files in Claude hold documents that count toward context when they are used in conversations. This affects billing for Pro, Max, and Ultra subscribers who have passed their included limits and are running on usage credits, the pay-as-you-go option charged at standard API rates. Usage credits apply to all tokens processed, and project content is included in that total.